People who kept Cowork work organized locally may wonder what happens to its memory once that work lives in their Claude account. As long as memory is on, a copy of it travels along when the move from computer to account takes place. The feature involved is **Projects**, and in the unified Claude experience, where chat and Cowork are combined, you can use projects in any conversation.